**Why `reason` reads `scan-unavailable` with a hyphen**

Code that compares a plugin scan's `reason` against `scan_unavailable`, `scan_did_not_finish` or `scan_invalid_archive` can miss a match if the Plugins API response spells the value with hyphens, as in `scan-unavailable`. The values describe the same errored content scan causes, with each underscore replaced by a hyphen. That spelling is returned to requests that send the `ce-plugins-2026-09-01` beta.